**Webflow plugin for Claude: eleven more tools**

The Webflow plugin for Claude connects Claude to the Webflow website platform, and its 24 listed tools include the following eleven:

```
data_cms_tool
data_analyze_tool
data_agent_instructions_tool
data_comments_tool
data_enterprise_tool
data_forms_tool
data_localization_tool
data_scripts_tool
data_sitemap_tool
data_sites_tool
data_webhook_tool
```

Every name in this group begins with `data_` and ends with `_tool`. They appear in the plugin's listing on the Claude marketplace.